**Working in a Git repository on a self-hosted Claude Managed Agents server**

*New to this. I want my agent to work in a GitHub repo, and I'm copying the example agent from the hosted Accessing GitHub guide. What must change on our self-hosted server?*

Two server-side changes apply. First, allow the Git host in the settings of your self-hosted Claude Managed Agents server. That step is needed for working in a Git repository there.

Second, the example agent in the hosted Accessing GitHub guide needs `api.githubcopilot.com` on the server's allowlist for MCP servers. Treat this as a separate item from allowing the Git host. Since you're copying that particular example agent, make both changes before you run it.